**Q: File reads and writes inside anthropic-sdk-python tools. Rules?**

There are three, listed under "Careless file I/O in tools" among the common mistakes in the CLAUDE.md contributor guide of Anthropic's `anthropics/anthropic-sdk-python` repository.

First, a tool reads and writes exact bytes. Second, its file access goes through `_secure_fs.py`. Third, in async paths, blocking work is moved to a thread with `run_sync`. The first two rules cover file I/O in tools generally, while the `run_sync` rule applies to async paths. An async tool that touches files therefore follows all three.